**The `<channel source="plugin:fakechat:fakechat">` event**

`<channel source="plugin:fakechat:fakechat">` is the form in which the model receives a message from fakechat, Claude Code's localhost demo channel (research preview). The source value is the plugin's scoped server name. The terminal presents the same message differently, as an inbound channel line:

```text
← fakechat · web: what's in my working directory?
```

Claude reads the event, does the work, and calls fakechat's `reply` tool, which puts the answer in the chat UI. Claude Code may request permission for the first reply; approve it if so.